**Q: While hill-climbing a Claude app against an eval, does the runner save transcripts for held-out cases too, or only the ones meant for analysis?**

It saves all of them. The eval runner writes a trace, meaning a transcript file, for every case it runs, whichever split the case belongs to. A round's `traces/` directory therefore mixes train transcripts with test transcripts. Train is the slice that may be read when looking for fixes, and test is scored but never opened. For that reason, never give the whole directory to the analyzer, the subagent that reads failures and proposes the next change. Hand it only the train-split files from the previous round, so that held-out content can't shape the change it proposes.